**A colleague just asked me to make our Zoom Meeting SDK app "join two meetings at once", and I'm new to this. What should I ask them before I start?**

Three questions are listed in the meeting-sdk reference on multiple meetings that ships with the Zoom plugin, a partner-built Claude plugin in the GitHub repository anthropics/knowledge-work-plugins. Ask first about the platform: Web, Windows/macOS, Android/iOS or Linux. Next, find out whether your colleague needs audio/video in both meetings concurrently, or only wants to monitor or view one meeting while connected to another. Finally, ask whether there are any compliance constraints, such as on recording or transcription. The same reference notes that two meetings at once typically calls for two separate Meeting SDK instances.